**`skill.md` in the assistant-ui Managed Agents quickstart**

`skill.md` is the file in the assistant-ui × Claude Managed Agents quickstart (anthropics/claude-quickstarts) that holds the setup walkthrough, gotchas and debugging notes. The README's first setup route has Claude read it and drive the whole process. A developer runs:

```bash
cd managed-agents/assistant-ui
npm install
claude
```

The developer then asks "walk me through setting this up."